A screenshot can serve as the starting point for a new app or website. Someone who sees an app or site they love can capture it, upload the screenshot, and receive a build inspired by it that they are able to adjust to suit their preferences. The platform offering this is Lovable, whose Claude Marketplace listing calls the capability "Build from inspiration".